# Code review: history handling in a Python agent loop

This review covers `run_task()`, the Python agent loop in the Claude Cookbook's latency optimization guide for the Claude API. `cached()` is the notebook's helper for placing a prompt-cache breakpoint on a content block, and `desk_agent` is its example agent module.

```python
system = [cached({"type": "text", "text": prompt})]
...
messages = list(history)
for k in {0, len(messages) - 1}:
    *before, last = messages[k]["content"]
    messages[k] = {"role": "user", "content": [*before, cached(last)]}
```

**Breakpoints.** The system prompt is cached, and two further breakpoints land on the last content block of the first user turn and of the newest user turn. They are written into `messages`, a copy made for this request. The stored `history` therefore never carries an old breakpoint into a later request.

```python
history.append({"role": "assistant", "content": m.content})
uses = [b for b in m.content if b.type == "tool_use"]
...
with ThreadPoolExecutor(max_workers=8) as pool:
    results = list(
        pool.map(
            lambda b: desk_agent.call_tool(task, b.name, b.input, big_pages=big_pages), uses
        )
    )
blocks = [
    {"type": "tool_result", "tool_use_id": b.id, "content": r}
    | ({"is_error": True} if r.startswith("ERROR: ") else {})
    for b, r in zip(uses, results, strict=True)
]
history.append({"role": "user", "content": blocks})
```

**Assistant turns.** The loop stores the whole of `m.content`, the reply's content, so thinking blocks stay in the history alongside the tool calls.

**Tool execution.** All lookups requested in one turn run side by side on up to eight worker threads. Their results return as `tool_result` blocks, each tied to its call by `tool_use_id`, inside a single user message and in the order the calls were made.

**Failures.** A result whose text begins with `"ERROR: "` gains `"is_error": True`, and a successful result carries no such key. The prefix check must match whatever your own tool functions return when they fail.